# How to block a model in Claude Code on macOS or Linux

A `PreModelSwitch` hook runs before Claude Code applies a model switch that you or a client requested. It can block the switch, require confirmation, or show the cost in advance. The event needs Claude Code v2.1.251 or later. These steps refuse switches to Opus 4.6.

**1. Register the hook.** The matcher selects the target model, and the command reads the hook's JSON input from stdin with `jq`:

```json
{
  "hooks": {
    "PreModelSwitch": [
      {
        "matcher": "claude-opus-4-6",
        "hooks": [
          {
            "type": "command",
            "command": "TO_MODEL=$(jq -er '.to_model // \"\"') || { echo \"Blocked: can't read hook input\" >&2; exit 2; }; case \"$TO_MODEL\" in *opus-4-6*) echo 'Opus 4.6 is retired for this project. Use a newer model.' >&2; exit 2;; esac"
          }
        ]
      }
    ]
  }
}
```

Exit code 2 refuses the switch. The command uses it in two cases, writing a message to stderr each time: when the input can't be read, and when `to_model`, the ID of the model being switched to, contains `opus-4-6`.

**2. Keep the `to_model` check.** It looks redundant next to the matcher, but it isn't. Matchers are compared against the target's canonical model name. If Claude Code can't determine that name, as with a custom model ID known only to your LLM gateway, it runs every PreModelSwitch hook whatever the matcher says. A hook that exited 2 without looking at `to_model` would block those switches too.

**3. Test it.** From a session on a different model, run `/model claude-opus-4-6`. Claude Code stays on the current model and reports that a PreModelSwitch hook blocked the switch, giving your stderr message as the reason.